**Why is my Claude Code session running on a model I didn't pick?**

*I saved a model, but today the session seems to be on something else. Is that a bug?*

It can be expected behavior. Claude Code normally uses the model you set, or your account's default when you haven't set one. Two kinds of situation can put you on another model. If your organization controls models, admins can block certain models or set a default that overrides the one you saved. Separately, Claude Code can move to a fallback model when your chosen model is unavailable or when a safety classifier flags a request. Run `/status` in the session to confirm which model is actually serving you.